**Q: Doesn't `/setup-zoom-mcp` in the Zoom plugin simply assume MCP is the answer and wire it up?**

Not as the README describes it. In the Zoom plugin for Claude, part of `anthropics/knowledge-work-plugins`, the `/setup-zoom-mcp` workflow has two jobs: it decides when Zoom MCP fits, and it sets up a safe Claude workflow. Judging whether MCP suits the task is part of the command.

You describe what you want Claude to do with Zoom. The README's example, under the heading "Designing an MCP flow," asks for three things:

```text
/setup-zoom-mcp I want Claude to search meetings, pull recording resources, and create follow-up docs
```

The skill behind the command is at `skills/setup-zoom-mcp/SKILL.md`, and the plugin's bundled Zoom MCP servers are defined in `.mcp.json`.